**Q: I only want the number from Clinical Trial Forecast, not the write-up. Can I skip the report, and where does the result land if I do?**

You can. Anthropic's Clinical Trial Forecast skill has five phases, and the report is written in phase 5. To end the run after phase 4, the Monte Carlo model, add this line under RUN SETTINGS in the request you send in Claude Science:

```
Stop after phase: 4
```

With the report skipped, the forecast is the value `pts_overall`, which stands for probability of technical success. You will find it in `outputs/work/project/sim/results.json` inside your run folder.